Synthetic patients have carried an allergy clinic's symptom-diary analyzer through testing. Its developer now wants to send real diaries to the Claude API and has been searching old email for someone at Anthropic who can send paperwork.

For an eligible organization, the steps are in the Claude Console. Real diaries are protected health information (PHI), and processing PHI through a HIPAA-ready integration takes two things together: a signed Business Associate Agreement (BAA) and a HIPAA-enabled organization. One without the other is not enough. Eligible organizations can review and execute the BAA and enable HIPAA readiness directly from the Console. Coverage then extends only to supported API features, so the developer checks each feature in use against the feature eligibility table. The Console is for setup here: processing PHI through the Console interface is not covered.